At a construction firm, estimators run two separate Claude API calls: one applies the company's cost formulas, and a second turns pasted results into slides for the client. The developer wants a single call.

Agent Skills, folders of instructions and scripts run through the code execution tool, can be combined in one Messages API request. Combining suits tasks that span document types or domains: custom domain logic plus document generation, Excel analysis plus a PowerPoint deck, or a Word report plus PDF export. In the Python SDK:

```python
client = anthropic.Anthropic()

response = client.messages.create(
    model="claude-opus-5-6",
    max_tokens=4096,
    container={
        "skills": [
            {"type": "custom", "skill_id": "skill_01AbCdEfGhIjKlMnOpQrStUv", "version": "latest"},
            {"type": "anthropic", "skill_id": "pptx", "version": "latest"},
        ]
    },
    messages=[{"role": "user", "content": "Cost this renovation and build the client deck"}],
    tools=[{"type": "code_execution_20250825", "name": "code_execution"}],
)
```

No spreadsheet is produced here, so `xlsx` stays out of the list. Including Skills that the task does not use impacts performance.